**Telling the right identifier from the other strings in a config file**

Tomasz inherited a configuration file from a colleague at a design agency. It lists Slack channel names, friendly labels such as "Brand team access", and several opaque strings. He needs to know which value to put in the URL to fetch the access set that Claude uses in Slack.

That access set is a Claude Tag Bundle, a named set of connectors, Plugins, repositories, credentials, and domains. The Get Bundle endpoint in the Claude API's beta organization API takes one path parameter, `bundle_id`:

```
GET /v1/organizations/claude_tag/bundles/{bundle_id}
```

`bundle_id` is a string holding the Bundle's identifier, and that identifier starts with `capp_`. The prefix gives Tomasz his answer: the value beginning with `capp_` goes in the path, while the friendly label and the channel names do not. He adds a check to his script that rejects any value lacking the `capp_` prefix.